**Worked example: a launch brief in Claude Docs**

A product manager needs a brief for the sales team and uses Claude Docs, the feature for writing shared, living documents with Claude. Her first idea is to type "a launch brief," but a request works better when it gives the purpose, the readers, and the coverage. She writes: "A two-page launch brief for our sales team covering pricing, timing, and the top three customer questions." Because the pricing details sit in a spreadsheet in Google Sheets, which she has connected to Claude, she names that file too.

Claude asks a few clarifying questions before it begins, then drafts on screen. It isn't limited to her one message: her files, memory, projects, skills, and connected apps are all context it can draw on. While drafting, it leaves comments that explain its choices.

Next she wants a visual. Rather than pasting a screenshot, she asks for a chart, and Claude pulls the data from the connected app and builds the chart inside the doc. A diagram, graph, or timeline could be added the same way.

One paragraph runs long, so she selects it and leaves a comment that mentions @Claude with a request to shorten it. Claude replies in the thread, makes the change, and explains what it did and why. She shares the doc by link, with no need to copy it into another tool.

A week later the spreadsheet changes, but the chart stays as it was, because charts and diagrams in Claude Docs don't update on their own. She asks Claude to pull the latest data to refresh it.